A museum's developer builds a Python agent that describes scanned exhibit posters. He wants it to work only from the scans and never search the web, so he simply leaves web search off his list of permitted tools and assumes it is gone.

In the Claude Agent SDK, that omission does less than he expects. `allowed_tools` names the tools that Claude may use without asking. A tool missing from it, such as the built-in `WebSearch`, is still available and merely needs approval before use.

The setting that matches his goal is `disallowed_tools`. Adding `WebSearch` to `disallowed_tools` removes the tool entirely from Claude's context. The same distinction matters for read-only tools: `Read` is always allowed by default, so dropping it from `allowed_tools` does not switch it off.